**Sonnet's response to a turn-2 advisor nudge**

The turn-2 nudge, a user message placed before the second assistant turn that urges an executor model to use Claude's beta advisor tool, tends to produce a consult on the spot. That held for Sonnet executors too: 74 percent of nudged attempts in Anthropic's tests called the advisor model immediately. Since the reminder can pull the call forward this strongly, find out at which turn your executor first calls the advisor unprompted, and do so before introducing the nudge.